When the model opens a tab, moves to another tab or asks which tabs exist, it learns the outcome from the `browser_state` block. This holds for the browser toolset (`browser_toolset_20260801`) in the beta helpers of the Anthropic TypeScript SDK. The values that a driver returns from the corresponding member tools stay hidden from the model. The three members affected are `list_tabs`, `new_tab` and `switch_tab`.